**Detaching a workspace from a federation rule in the Claude API**

To take one workspace off a workload identity federation rule, an administrator first needs the right credential, because an Admin API key will not work here. The request must carry an OAuth access token scoped to `org:admin`, issued through a workload identity federation rule or obtained by running:

```
ant auth login --scope org:admin
```

With that token, the caller sends `DELETE` to `/v1/organizations/federation_rules/{federation_rule_id}/workspaces/{workspace_id}`. The Claude API beta reference names this operation Remove Federation Rule Workspace.